A developer building a database migration agent has several long jobs going at once. She goes looking for an endpoint that lists the unfinished tool calls and a setting that expires the stuck ones.

With async tools on the Claude Messages API, where a call is first answered with `status: "running"` and completed later, that bookkeeping belongs to the application. The API keeps no connection open during a wait, measures no timeout, and doesn't report which calls are running. It reads a call's state only from the conversation.

Her application therefore has four duties. It runs the migration work, keeps track of the running calls, does the waiting when Claude calls the `wait` tool, and sends each result when it's ready. A migration call counts as running until its final `tool_result` is in `messages`.